`anthropic-user-profile-id` carries a billing hazard in Linked billing, a beta feature of Claude Platform OAuth. The header holds the ID of a user profile, the record that represents a customer who has linked their Claude organization to your app. On a customer-billed Claude API request, Anthropic charges the organization behind whichever linked profile the header names. If that profile belongs to a different linked customer than you intended, that other customer's organization is billed and no error comes back. Your back end has to verify the profile ID on every request it sends.